**Q: Which chart for which data in a strip profile?**

The fsi-strip-profile skill from the investment-banking plugin in Anthropic's anthropics/financial-services repository gives Claude a mapping for company profile slides:

| Data Type | Chart Type |
|---|---|
| Revenue trends | Line or column (multi-year) |
| Geographic breakdown | Horizontal bar |
| Product mix | Pie with percentages |
| Financial comparison | Column |
| Stock price (1Y daily) | Line |

Multi-year revenue trends are the one case with a choice, since either a line or a column chart is accepted. Revenue split by region would go in a horizontal bar chart, a product mix in a pie chart showing percentages, and one year of daily stock prices in a line chart.